# True or false: streaming and continuing a compacted Claude chat

These five statements concern threshold compaction in the Claude Messages API, using the Python SDK and `claude-opus-5-6`. The feature is in beta and replaces older context with a summary, delivered as a `compaction` block, once input tokens reach a threshold.

**1. The summary streams in fragments that must be concatenated.**
False. A `content_block_start` event is followed by exactly one `content_block_delta` containing the entire summary, then `content_block_stop`.

**2. A handler can tell that compaction has begun before the summary arrives.**
True. Inside `client.beta.messages.stream(...)`, check `event.content_block.type` on `content_block_start`: `"compaction"` marks a compaction, and `"text"` marks a text response. Completion shows up as a delta of type `"compaction_delta"`.

**3. The summary is read from `delta.text`.**
False. That field belongs to `text_delta`. The summary is in `delta.content`, safely read as `delta.content or ''`.

**4. The next turn reuses the same list, beta flag and edit.**
True. Collect the accumulated message when the stream ends, append it, and add the user's follow-up:

```python
# inside the `with ... as stream:` block, after the event loop
message = stream.get_final_message()
messages.append({"role": "assistant", "content": message.content})

# next turn
messages.append({"role": "user", "content": "Now add error handling"})
response = client.beta.messages.create(
    betas=["compact-2026-01-12"],
    model="claude-opus-5-6",
    max_tokens=16000,
    messages=messages,
    context_management={"edits": [{"type": "compact_20260112"}]},
)
```

**5. Once a `compaction` block exists, earlier messages can always be deleted.**
False. Sending only the block and what follows it is allowed, with two exceptions. If the block's `content` is `null`, nothing was compacted and the originals have to stay. With async tools, a tool call can still be running at the block, so deletion isn't always safe.